A kitchen voice gadget reads Claude's replies aloud and stops listening to the Messages API stream the moment a content block closes. Its firmware developer can't tell finished answers from ones that were cut short.

The reader quits too early. When a safety classifier stops a response (a streaming refusal), the stream can end with three events in this order:

1. `content_block_stop` closes the block.
2. `message_delta` carries `stop_reason` `"refusal"` and its `stop_details`.
3. `message_stop` ends the stream.

The first of these, for example `{"type":"content_block_stop","index":0}`, holds no stop reason, and no error event marks the refusal. The gadget should keep reading through `message_stop`, take the stop reason from `message_delta` along the way, and speak a notice of its own when the value is `"refusal"`.